A pull request that only changes `claude-fable-5-1` to `claude-fable-5-2` leaves the upgrade unfinished. A reviewer has five questions to ask about it. Does the code edit earlier conversation history? Does a router or fallback move conversations to other models, most of which can't read the new model's thinking blocks? Is `computer_20251124` still declared outside Amazon Bedrock? Which model serves as advisor when the advisor tool is in use? Have the evals been rerun across effort levels? Those five checks, together with the ID change, make up the migration from Claude Fable 5.1 to Claude Fable 5.2.